A structured discovery report with open questions is the output when Claude Cowork's Brand Voice plugin looks for a company's brand materials. Producing it means searching whichever enterprise platforms are connected, from Slack, Gong, Granola and Figma to Box, Google Drive, Confluence, Notion and Microsoft 365/SharePoint, and then triaging the results. The discover-brand agent does that searching and triage autonomously, and the discover-brand skill is what coordinates it.